**WorktreeCreate output model**

WorktreeCreate hooks in Claude Code don't follow the standard allow/block decision model. What determines the outcome is whether the hook succeeds and what path it returns. The hook must return the path to the worktree directory it created, and Claude Code makes that path the working directory for the isolated session. When the hook fails, or finishes without producing a path, worktree creation fails with an error. Claude Code discards `systemMessage` and `continue` from this hook's output.